According to the clinical-trial-protocol skill in Anthropic's anthropics/healthcare repository, the principal investigator or a qualified, trained designee obtains informed consent, and does so before any study-specific procedures. The language is the participant's native one, at an 8th grade reading level and free of jargon. The process combines a verbal explanation, a written informed consent form (ICF), time to review of at least 24 hours if possible, and answers to questions, with emphasis on voluntary participation and the right to withdraw.